**Q: I'm new to Claude for Manufacturing and I can never remember skill names. A vendor shipped us bad parts and I want to look for someone else. What do I type?**

Plain words will do. The supplier-escape-to-alternate-source skill in Anthropic's Claude for Manufacturing plugin is meant for any request to source around a supplier who caused a defect. Its description lists three sample phrasings: "run the supplier escape chain," "a supplier caused this, find us an alternate," and "supplier escape to alternate source." The second one is close to what you already said. The skill then runs a chain that writes up the nonconformance, establishes root cause against the supplier, records the corrective action and builds a request for quote (RFQ) for an alternate source.